**How to run the Claude Financial Data Analyst locally**

The Claude Financial Data Analyst is a Next.js application for analyzing financial data through chat, with Claude doing the analysis and interactive charts displaying it. Anthropic publishes it as a quickstart, or starter project, in the claude-quickstarts GitHub repository. These steps follow its README.

**Before you start.** Two things are required. The first is a Claude API key, which the application needs for its Claude integration. The second is Node.js 20 or later, a minimum set by `@anthropic-ai/sdk` v1, the package name of the Anthropic TypeScript SDK.

**Step 1. Clone the code and enter the project folder.** The clone URL in the README uses the name `anthropic-quickstarts`, and the project sits in the `financial-data-analyst` folder inside it.

```bash
git clone https://github.com/anthropics/anthropic-quickstarts.git
cd anthropic-quickstarts/financial-data-analyst
```

**Step 2. Install the dependencies.**

```bash
npm install
```

**Step 3. Supply the API key.** Create a file named `.env.local` in the root directory and give it the following line, with your own key in place of `your_api_key_here`.

```env
ANTHROPIC_API_KEY=your_api_key_here
```

**Step 4. Start the development server.**

```bash
npm run dev
```

**Step 5. Open the application.** Point a browser at http://localhost:3000 to see the result.